**What `type` do I filter on in the Compliance API Activity Feed to find Claude project tag edits?**

There are two types, depending on the change made through the Admin API's project tags beta:

- `claude_project_tag_key_values_updated` is recorded when you add a value to a tag key's list.
- `claude_project_tags_updated` is recorded when you set or remove tags on a project.

Each request that changes something adds one activity to your organization's feed. One gap is possible: if a request returns a `503` error but did make the change, the feed might have no activity for it. After a `503`, a missing activity doesn't prove that the change failed.